**Q: Our code is split between a backend repo and a frontend repo on GitHub. I figured Claude Managed Agents could only see one repository at a time. Do I have to merge them?**

You don't need to merge them for that reason. Claude Managed Agents works with GitHub through a resource named `github_repository`, and the integration includes multi-repo mounting, which is the feature that fits your backend and frontend case.

The GitHub integration covers token rotation too, so look there when the time comes to replace a token. For the exact shape of the `github_repository` resource, along with multi-repo mounting and rotation, see `https://platform.claude.com/docs/en/managed-agents/github.md`.